The `oncall-handoff` skill's report template (claude-tag-oncall plugin, anthropics/claude-tag-plugins) allows a handoff report one dry aside, and only where the numbers have already earned it. The template states just this summary; the full rule lives in step 4 of the skill. The report's TL;DR is separately marked "No jokes here."